**Our system prompt runs to about 60,000 characters. Will Claude Managed Agents accept that on an agent, or do I need to squeeze it into `description`?**

It fits in `system`, and that is where it belongs. On a CreateAgent request in Claude Managed Agents (beta, header `anthropic-beta: managed-agents-2026-04-01`), the `system` prompt is optional and can be up to 100,000 characters. The `description` field is also optional but much smaller, with a limit of 2048 characters, so your prompt wouldn't fit there.

Two fields are required: `model`, and `name`, a string of 1 to 256 characters. An empty name therefore doesn't qualify.

```json
{
  "name": "Support triage",
  "model": "claude-opus-5-6",
  "description": "Sorts incoming tickets by topic.",
  "system": "You read each ticket and assign it a topic."
}
```